Leila is preparing a short lunchtime demo for colleagues in development, security and administration. She has just connected her coding assistant to the company's artifact platform and needs realistic questions that will interest each group.

The listing for the JFrog plugin for Claude Code suggests five single-request prompts she can use once the plugin is installed and authenticated:

- "Is it safe to upgrade to package-name version X.Y.Z?"
- "Show me curation audit events from the last 7 days"
- "Which build produced artifact-name in repo-name?"
- "Which MCP am I allowed to install?"
- "Provision a new project and create a local NPM repository for it."

Names such as package-name, artifact-name and repo-name are placeholders for Leila's real values. The prompts cover upgrade safety, curation auditing, build metadata, governance of MCP tools and project administration. Claude Code takes them in natural language, and relevant requests are routed through JFrog for action.